At a biotech company on an Enterprise plan, an administrator logged every change to the Claude Science desktop app's settings in a shared document by hand. She also asked scientists to paste in their sessions when a project lead wanted to look back at one.

The Compliance API replaces both habits. On Enterprise plans with it enabled, the organization gets a record of Claude Science settings changes and its own read-only transcripts of members' Claude Science sessions. This coverage is in beta.

She shouldn't treat the transcripts as complete, because some sessions aren't captured. Among them are sessions in organizations with HIPAA compliance enabled.

For Enterprise, access to the standalone app ended on January 8, 2027 (December 16, 2026 for other plans), and Claude Science is now part of Claude.